**Does `session.status_idle` mean my Managed Agents turn is finished?**

*My Python streaming loop breaks on any `session.status_idle` event. I figured idle equals done, but I have custom tools in play and I'm no longer sure.*

Idle alone isn't enough to stop on. In Claude Managed Agents, the idle event carries a `stop_reason`, and the type `requires_action` means that the session is waiting on your client. Keep streaming in that case. Break only when the stop reason is something else. A guard on the `case` expresses this in the Python SDK:

```python
with client.beta.sessions.events.stream(session.id) as stream:
    for event in stream:
        match event.type:
            case "agent.custom_tool_use":
                ...  # handle by evaluated_permission
            case "session.status_idle" if event.stop_reason.type != "requires_action":
                break
```

With the guard in place, an idle event of type `requires_action` matches no case and iteration continues.